# Migration guide: from supervised chat to unattended runs on Claude Fable 5

Moving a Claude Fable 5 agent from a live chat to a pipeline removes the person who used to nudge it and follow along. Two things need replacing.

## The nudge

In rare cases deep into a long session, Claude Fable 5 writes something like "I'll now run X" and ends the turn with no tool call, or asks permission it does not need. In chat, "continue" or "go ahead and do it end to end" is enough, and a checkpoint instruction can spell out when pausing is appropriate.

A pipeline has nobody to send that reply, so add a system reminder covering these points:

- The user is not watching in real time and cannot answer mid-task, so "Want me to…?" and "Shall I…?" block the work.
- Reversible actions that follow from the original request proceed without asking.
- Follow-ups may be offered once the task is done; permission may not be requested before work that was already discussed.

## The shared context

With many tool calls or a large working context, Claude Fable 5 can produce dense arrow chains, deep implementation detail, overly technical wording, or allusions to thinking the user never saw. A communication-style addendum mitigates this. Shorthand between tool calls stays acceptable, but the final summary is the user's first look at the work, and the addendum asks for:

1. One opening sentence on what happened or what was found.
2. The one or two things needed from the user, explained as if new.
3. Complete sentences and spelled-out terms, with working vocabulary left behind unless re-introduced.
4. A plain-language clause for every file, commit, flag or other identifier.
5. Clear over short when the two conflict.